Checking a draft, a sector analyst notices that the part weighing the case for the stock against its dangers reads partly like her team's earlier research and partly like fresh prose. She asks which is which.

The initiating-coverage skill, in the equity-research plugin of Anthropic's financial-services repository, builds it from both. In Phase B of Task 5 (Report Assembly), Section 1 opens with the level 1 heading "Investment Thesis & Risks". The Risk Assessment is extracted from the Task 1 markdown research file. Markdown marks such as `##` and `**` are removed in the conversion to Word formatting, and paragraphs are added by splitting on blank lines.

A level 2 heading, "Investment Thesis", is added next. Its 800-1,200 words are newly written and based on all the analysis. The risks are the reused portion, and the thesis is the new one.